Variant v1 of the support-desk "as-tool" example run in anthropics/single-agent-loop-kit, the variant that calls the `diagnostics` subagent as the tool `diagnose_device`, was evaluated with this command:

```
python3 evals/run_eval.py --variant v1 --reps 2
```

The evaluation ran on 2026-10-09, from 13:50 to 14:06 UTC, using the model claude-opus-5. It completed with 0 harness errors.